**When the list shows an earlier last-activity time than a lookup**

A Claude Enterprise integration may see one last-activity time for a local session in the Compliance API list and a later one when it fetches that session or its messages directly. The direct fetch is the exact one, always matching the latest retained call. The list can lag briefly when the session is still active at a page boundary or at the top of a `created_at` window. A periodic reconciliation over an older window handles this more thoroughly than a larger polling overlap. The list value with this lower-bound meaning is `updated_at`.